Seeing a file in a Claude Files API list response does not prove that it is still usable. Expired files stay listed, and their metadata stays readable at `GET /v1/files/{file_id}`, for up to 30 days. Your code can skip them by checking each file's `expires_at` timestamp against the current time. If you would rather clear the leftover metadata now than wait out the 30-day window, send `DELETE /v1/files/{file_id}` for the expired file.